**Q: We have donor, email and volunteer data in three systems that never agree. What did Montgomery County Food Bank do about the same mess?**

Jay Martin, the Marketing and Communications Manager, and Stephanie Arend, the Data Analytics Manager, wanted a past volunteer to appear in the right email and donor lists for targeted campaigns. Third-party import tools never closed the gaps between the platforms. With Claude Fable, they began matching records across the donor, email and volunteer platforms, and email bounces fell, according to the Claude case study. Arend said clean data had been a faraway goal until Fable helped them "finally turn the corner." One limit applies: the team keeps donor records, which hold personal information, out of Claude.